**Looking up one customer's EFS status**

To find out whether a customer is approved for Enterprise Frontier Safeguards (EFS), a platform on Claude Platform fetches that customer's user profile by its ID and reads a single field. The request is `GET /v1/user_profiles/{id}`, and the field to read is `programs.efs`. Code written in C# or Go accesses it as `Programs.Efs`. In the API reference, the entry to look for is `user_profile_efs_program`, found on `user_profiles`.

```
GET /v1/user_profiles/uprof_011CZkZCu8hGbp5mYRQgUmz9
```